**Q: Our support bot retries refused messages on a second Claude model, then flips back to the original model for the next turn. I thought that was the standard approach. Is it?**

Claude Platform's pattern works differently. In "Retrying a refused request on another model," your code detects the refusal, sends the request to a second model, and keeps the conversation there. The later turns go to the second model, so the retry is a change of model for the conversation and does not end after one message. To match the pattern, have your bot remember that a conversation has moved, and route that conversation's following requests to the second model.